Match results for an amateur football league sit in `data.csv`, and the volunteer maintaining the league's Go backend is unsure what form the data must take before an agent can receive it. For Claude Managed Agents, the Anthropic Go SDK's `client.Beta.Files.Upload` takes an open file handle in the `File` field of `anthropic.BetaFileUploadParams`, so the value returned by `os.Open` can be passed straight in.

```go
csvFile, err := os.Open("data.csv")
if err != nil {
    panic(err)
}
defer csvFile.Close()

file, err := client.Beta.Files.Upload(ctx, anthropic.BetaFileUploadParams{
    File: csvFile,
})
if err != nil {
    panic(err)
}
fmt.Printf("File ID: %s\n", file.ID)
```

Two errors are checked, one after opening and one after uploading, and the deferred `Close` releases the handle. The returned `file.ID` is the value that later mounts the results into an agent session.